**Truncated or rewritten responses in auto mode**

A gateway timeout, or buffering that ends a response early, is the first suspect when Claude Code auto mode's server-side checks appear to be on yet produce nothing usable. The second suspect is any gateway component that alters the response body, and something beyond the LLM gateway, such as a hook, remains possible too. The pattern that points here is a `/status` **Auto mode server** value of `Enabled` at both readings, before the first prompt and after the reply, together with `gave no verdict` or `auto mode's check had no usable answer` in the session.